**How do I get Claude Code to use my virtualenv?**

*I told Claude to activate my Python venv as its first step and then run the tests, but the tests didn't use it. Isn't activating once enough?*

Not when the activation happens inside the session. Claude Code's Bash tool doesn't share a shell process between commands, and an environment variable that one command exports isn't there for the next. Activate the environment yourself before launching Claude Code. In your terminal, run something like this first:

```bash
source .venv/bin/activate
```

Then start Claude Code from that shell. The same advice applies to conda: activate the conda environment first and launch Claude Code afterward.